Every Monday, Tomás opens Claude Code on a logistics dashboard and retypes the same background: he is the data analyst, he prefers short answers, and the team already settled on its charting approach. He keeps these reminders in a text file to paste in.

Auto memory in Claude Code covers this. It is the set of notes Claude saves across sessions: your role and preferences, corrections you give it, project decisions, and where to find information outside the project.

The notes live under `~/.claude/projects/`. Each project gets its own memory directory, keyed by the repository path, so the dashboard's notes sit apart from those for Tomás's other repositories. While auto memory is on, the current project's `memory/MEMORY.md` loads at session start, and the topic files it lists are read on demand.